`/apollo:enrich-lead` is a skill in the Apollo plugin for Claude Code and Cowork. It accepts a name, company, LinkedIn URL or email and returns a complete contact card. The card includes email, phone, title, location, company details and suggested next actions. The skill handles fuzzy lookups such as "CEO of Figma", and it falls back to search when an exact match fails.